A link-shortening assistant extracts URLs from the model's tool calls with a regular expression run over the raw text. Following a switch from Claude Opus 4.1 to Claude Opus 5.6, some addresses with slashes or accented letters come out mangled, and a lookup tool that needs an exact label match occasionally finds nothing.

Two tool-input changes are involved. Compared with Claude Opus 4.5 and 4.1, Claude Opus 5.6 might escape Unicode characters or forward slashes differently. The developer should replace the regular expression and read the tool call's `input` (`Input` in the C# and Go SDKs) with a standard JSON parser.

The second change applies only when coming from Claude Opus 4.1: on Claude Opus 5.6, string parameters keep their leading and trailing newlines. Any tool that matches strings exactly, like the label lookup, needs to be checked for that.